The **+** button under **Projects** in Cowork's left navigation creates a new Cowork project and offers three starting points. **Start from scratch** makes an empty project with a new folder, **Import a project** brings an existing claude.ai project into Cowork, and **Use an existing folder** points at a folder already in use. Next come a name and a short description, which tell the project apart in the sidebar, then the local folders Claude should access and any standing instructions. The project's settings accept more folders, links or projects from Chat at any time.